Omar, a solo game developer, switches between two models during the day: one for tricky physics bugs and another for routine cleanup. He wants high effort from the first and less from the second, and he had been resetting the level by hand after each switch.

The `/effort` command in Claude Code removes that chore. Claude Code 2.1.251 (August 28, 2026) changed `/effort` to save the default effort level per model, so each model kept its own setting when the user switched. Omar picks the first model with `/model`, sets its level with `/effort`, then does the same for the second. After that, switching brings back the level saved for that model.

For a one-off change, version 2.1.257 (September 1, 2026) added `s` in `/effort`, which changes effort for the current session only.